**How to follow up once an eval passes its health check**

Suppose an audit of your Claude API eval came back clean, or nearly so. An audit with no findings counts as a valid outcome, and nobody should manufacture concerns to make it look thorough. Two ongoing practices are still worth adopting, because they apply whatever the audit turned up.

**1. Close out any small items.** If the audit did leave minor findings, check whether each is a quick edit. Typical ones are to add a `status` field, pin a seed, normalise before comparing, randomise A/B, or re-draw the train/test split. An auditor should make changes of this size rather than merely list them.

**2. Run the eval as a living suite.** Three events call for an update:

| Event | Response |
|---|---|
| Production shows a new failure mode | Turn it into a case |
| An item becomes saturated | Harden it |
| The judge that grades outputs drifts | Re-calibrate it |

**3. Have the labels challenged from time to time.** Assemble three inputs for a strong model to read: the eval's cases, its rubric, and a handful of transcripts that have already been graded. Ask one question of it: where would a reasonable person disagree with the label?

**4. Scale the review when the case set is large.** A set of hundreds of items cannot be read inline, so the eval health checklist works in three tiers. Tier 1 runs programmatic checks across every case, and tier 2 reads a stratified sample of twenty to fifty cases closely. The tier-3 auditor is the larger-scale form of the strong-model review in step 3.